A freelance developer named Tomasz has agreed to add Claude to a client's Ruby booking tool. He opens RubyGems, the registry where Ruby libraries are published as packages called gems, and hesitates over the search box. Should he look for a package named after Claude, or after the company?

The package is named after the company. The Anthropic SDK for Ruby, the library that gives Ruby applications access to the Claude API, is published on RubyGems as the gem `anthropic`. Its listing lives at `rubygems.org/gems/anthropic`. The same word appears in both places where Tomasz refers to the package. In the Gemfile he writes:

```ruby
gem "anthropic", "~> 2.25.0"
```

In his Ruby code he loads it with `require "anthropic"`.